A QA tester clones a client's repository for the first time and opens Claude Code in it. Her usual side panel, drawn by an add-on she installed, doesn't appear, and the screen shows a question about whether she trusts this folder.

Nothing is broken. The add-on is a mod, a plugin that runs code inside Claude Code with the installing user's permissions. In an interactive session in a directory the user hasn't trusted yet, trust prompts come first: no mod loads until the user answers the trust prompt. Her panel can't show up while that question is still open, so the next step is to answer it.

The prompt only sets when mods load. It doesn't sandbox them, and a mod that then loads runs with her access to files, processes, and the network.